# Code review: a ticket classification call to Claude Haiku 5.5

A teammate submitted this Python call to the `anthropic` SDK for labeling insurance support tickets. The variable `prompt` holds the category definitions and the ticket.

```python
response = client.messages.create(
    messages=[{"role": "user", "content": prompt}],
    temperature=0,
    max_tokens=4096,
    model="claude-haiku-5-5",
)
```

**Blocking: remove `temperature`.** The intent is to keep predictions steady, but Claude Haiku 5.5, like other current Claude models, does not accept this parameter. Swapping in `top_p` or `top_k` is no fix, since those are not accepted either. Sampling stays at its defaults.

**Blocking: constrain the output.** With no sampling parameter to adjust, the output format is what keeps predictions consistent. Have the prompt ask for the label between `<category>` tags, and add a stop sequence, a string that ends generation, on the closing tag.

**Suggested version.** This matches the call in the `simple_classify` function from the Claude Cookbook guide "Classification with Claude":

```python
MODEL = "claude-haiku-5-5"

response = client.messages.create(
    messages=[{"role": "user", "content": prompt}],
    stop_sequences=["</category>"],
    max_tokens=4096,
    model=MODEL,
)
```

The single user message and `max_tokens=4096` were already the same in the submitted code and can stay.

**Checklist before merging.** That function demonstrates three prompt engineering techniques, and the change should cover all of them:

- The prompt template is structured, with category definitions and ticket presented in clear XML.
- The output is controlled with tags and a stop sequence.
- Sampling settings are left at their defaults.

The suggested call satisfies the third item and supplies the stop sequence for the second. The XML structure and the request for tags depend on how `prompt` is written, so please include the template in the next revision.